**Q: I assumed every Claude Managed Agents agent should get subagents and workflows, just in case. Does my little support bot need them?**

Probably neither. In Managed Agents (beta), a roster is a list of agents to delegate to (`subagents.predefined_agents`), and dynamic workflows let the agent write programs that run many agents in phases. Simple or single-step agents need no roster and no workflows. The same goes for an agent that answers one question at a time when answering involves no fan-out.

Two nearby cases come out differently. If a one-question-at-a-time agent delegates the reading for a question to copies of itself, give it a roster with `workflows: {"type": "disabled"}`. If what you want is a team of helpers or specialists, enable workflows. These settings belong to the `multiagent_20261001` type, which Amazon Bedrock doesn't accept.